Tiny print in a lab instrument's control software led a developer to give Claude close-up views of parts of the screen. The developer also added state to the driver so that the click after a close-up is read relative to the enlarged image, and those clicks now miss. That state should be removed. In the beta computer toolset of the Claude Python and TypeScript SDKs, returning an image from the `zoom` tool doesn't change the coordinate space. The next points Claude sends are still pixel positions in the full screenshot.

The driver, a subclass of `BetaAbstractComputerToolset20260801`, therefore applies the same screenshot-to-display conversion before and after a `zoom` call. Both corners of the `zoom` `region` are screenshot pixels too, and when the display differs in size they are scaled by the same factor as any `coordinate`.